**Q: Does our org's package mirror survive the move from the standalone Claude Science app to Claude?**

For most organizations it does. The package mirror your organization had in the standalone Claude Science app carries over to the virtual machine on members' computers. HIPAA organizations are the exception, and for them the mirror doesn't carry over.

Don't take this as a sign that the rest of your configuration moved with it. Most organization settings from the app don't transfer to Claude Science (beta) in Claude. Modal, NVIDIA BioNeMo NIM, and custom connector settings all stay behind, so an admin should review plugins, connectors, network access, and memory while setting up Claude Science.